**When the Claude API emits spans for a Message Batch**

`anthropic.messages.create` spans are tracing records that, per the release notes of December 10, 2026, the Claude API emits for the requests in a Message Batch. The timing follows processing: the spans are emitted when the API processes the requests. Two consequences were flagged. A large batch can send many spans, and with Full content the spans carry the prompts and replies of the batched requests.